**Tracking arrivals, departures and connection state in Zoom web video**

When a participant leaves a Zoom Video SDK for Web session, the departing user's ID sits in the first item of an array payload, so cleanup uses `payload[0].userId`. Arrivals call for a new UI container, and the connection's status is found in `payload.state`. Alongside its `peer-video-state-change` listener, the complete example in the partner-built Zoom plugin (Anthropic's knowledge-work-plugins repository) covers these cases with `user-removed`, `user-added` and `connection-change` respectively.

```javascript
client.on('user-removed', (payload) => {
  console.log('User left:', payload);
  stream.detachVideo(payload[0].userId);
});
```